**`BetaManagedAgentsSession` as the return value of Archive Session**

`BetaManagedAgentsSession` is the object that represents a Managed Agents session in the Claude API beta. It is what the Archive Session endpoint, `POST /v1/sessions/{session_id}/archive`, returns. In JSON, the object carries `"type": "session"`, as in this excerpt of the example 200 response:

```json
{
  "id": "sesn_011CZkZAtmR3yMPDzynEDxu7",
  "status": "idle",
  "title": "Order #1234 inquiry",
  "type": "session"
}
```